**When adverse event collection ends in Anthropic's clinical trial protocol skill**

The Step 4 guidance of Anthropic's clinical trial protocol skill ends adverse event (AE) collection for drugs 30 days after the last dose. Device studies may collect for longer, with the protocol specifying 90 days, 6 months or through the final visit, depending on device type and potential for late effects. Long-acting agents or biologics may extend the period too. Serious adverse events (SAEs) related to the intervention continue to be collected beyond the 30 days. If a participant contacts the site afterward with an event potentially related to the intervention, it is reported as an AE.